**Flat-test signature**

The flat-test signature is a score pattern seen while hill-climbing a Claude-powered app on an eval: train, the cases whose transcripts the analyzer reads, shows a healthy gain, while test, the held-out cases it never opens, does not move. The pattern marks a train slice that was selected for low baseline scores. Changes were tuned for the tail, and the selected cases regressed toward the mean on re-run. Drawing the split at random is the prevention.